**Grid-wide pairing and workspaces already paired**

A Grid-wide pairing in Claude Tag links a Slack Enterprise Grid to a Claude organization without requiring existing workspace pairings to be removed. Leave workspaces that are already paired connected while pairing the Grid. They stay paired and keep their Claude data. Once the Grid is paired, it appears in the **Connected workspaces** list with **Enterprise Grid** and **Active** in the **Status** column.